**`CLAUDE_CODE_WEBFETCH_SILENCE_MS`**

In Claude Code v2.1.333 or later, `CLAUDE_CODE_WEBFETCH_SILENCE_MS` is the maximum number of milliseconds that the WebFetch tool waits without receiving data. Once that time passes, the fetch fails with a message such as `No data for 30s`. On v2.1.336 or later the default is `30000`.

```bash
export CLAUDE_CODE_WEBFETCH_SILENCE_MS="45000"
claude
```

A value of `0` turns this limit off. Neither `0` nor a value above `60000` guarantees an unlimited wait, though: in both cases a fetch can still time out after 60 seconds with no data.